Anyone looking for the Datadog endpoints available to the @claude agent, whether for metrics, logs, monitors, downtime, dashboards, SLOs, events, APM/traces, incidents, notebooks, hosts and tags, users and teams, RUM, or key validation and org settings, can find them in one document. That document is titled "Datadog REST API — Endpoint Reference". Anthropic keeps it as `references/api.md` inside the datadog-api skill, which ships with the datadog plugin of the anthropics/claude-tag-plugins repository on GitHub.